**Capturing dates that turn up during intake or drafting**

An eviction notice date, a hearing date or an asylum filing deadline may come up while a law school clinic student is doing client intake. An objection window or the date an answer is due may come up in a filing draft. In the legal-clinic plugin from the repository anthropics/claude-for-legal, both situations lead to an offer to log the date: `/client-intake` proposes `/deadlines --add` with pre-populated fields, and `/draft` proposes adding the deadline that the draft mentions. The tracker behind both offers is the plugin's `/deadlines` skill.